Roughly two to three times as many pull requests merged per week, compared with the period before the Claude rollout, is one engineering result Anthropic reports for the healthcare company League. A second is the portion of code authored by AI, which stood at 98% after starting near 70%. League's engineering metrics platform tracked that share, and the case study places the rise in the four months following a 48-hour March event called the Accelatron.